**What does the finished /vendor-check report look like?**

The report from the vendor-check skill in Anthropic's Legal Productivity Plugin is titled "Vendor Agreement Status" with the vendor's name. It opens with the search date, the sources checked and any sources unavailable. Five sections follow. Relationship Overview gives the full legal name, the relationship type and CRM status if available. Agreement Summary lists each agreement with its dates, key terms and the location where the executed copy is stored. Gap Analysis compares what is in place with what may be needed. Upcoming Actions covers approaching expirations or renewal deadlines, required agreements not yet in place, and amendments or updates that may be needed. Notes holds relevant context from email and chat searches.